Terms acceptance for Enterprise Frontier Safeguards (EFS), a beta on Claude Platform on AWS, affects more than the workspaces you intend to run under EFS. Three main changes come with it. Access Transparency, which records Anthropic personnel access to covered data, can't be switched off after it turns on. The Compliance API turns on and starts recording activity. Anthropic can also copy data to your storage. Read through all three before anyone clicks **Accept terms**.